The TinyFish plugin for Claude includes eight components. Two deal with TinyFish itself: doctor, which diagnoses and repairs a setup, and feedback, which files structured feedback. The other six carry the tinyfish- prefix and deal with web work: tinyfish-authenticated for logged-in sites, tinyfish-automation for goal-driven browser automation, tinyfish-browser for a remote Chrome session controlled from code, tinyfish-monitor for tracking changes over time, tinyfish-research for search and page reading, and tinyfish-web for picking the right TinyFish tool.